**What can Claude reach when it runs on a schedule in Slack?**

To work out which tools a recurring job can use, look at what Claude can use when you type a request in that Slack channel, because the two match. The job draws on the connections of the channel it belongs to. For work involving a github.com repository, such as checking pull requests linked in open threads each morning, the connection in play is the GitHub one your admin configured for interactive use. This is how access works for Claude Tag scheduled jobs, one kind of routine.